**Tunnel check after an Owner account compromise**

The check of each tunnel comes before any archiving when only an Owner's account could be compromised in Claude Enterprise. It looks for an unknown certificate or token on each MCP tunnel. Only a tunnel that has one gets archived, and the later compromise steps apply only to an archived tunnel. If no tunnel has an unknown certificate or token, the Owner stops the response there and tells the engineer who runs the tunnel stack.